**Scoring single-answer questions with a letter verdict**

A single-answer benchmark such as BrowseComp needs only three outcomes per question: correct (A), incorrect (B) or abstain (C). A judge model picks the letter, and the share of questions marked "A" is the accuracy. In the Claude Cookbook's demo, a correct answer came back with `grader_letter` set to `'A'` and `accuracy` at `1.0`, alongside `example_id` and `extracted_answer`. The Python function in the cookbook's Messages API agentic search harness that produces this dictionary is `grade_browsecomp`.

```python
from utils.agentic_search import grade_browsecomp

GRADER_MODEL = "claude-opus-4-6"
question = SAMPLE_QUESTIONS[0]
result = sample(question["problem"])  # the harness's agent loop
bc_grade = grade_browsecomp(client, GRADER_MODEL, question, result["text"])
```